Verifying a full server backup takes a hosting company's assistant about fifteen minutes. The checker logs each volume as it passes, and the developer wants Claude to see those lines before the end.

On the Claude Messages API, progress updates for async tools fit this goal: they carry new output from a call that is still running. The assistant is built on Anthropic's sample Python async tool loop, which omits them. Adding them touches two functions.

First comes `take_finished`, the code that waits for and collects results. It handles only calls that finish, so it must also handle and collect new output.

Second is `add_results`, which puts results in `messages`. It must follow the rules for a response that was left out of `messages`. When ending a call, for example, if no Claude response follows the call's last result, that result is replaced, and a progress update's output is kept in the replacement.